**Anti-pattern catalog: four ways to mishandle Claude refusals**

Each entry concerns applications on the Claude Messages API. A *refusal* is a successful response with `stop_reason` set to `refusal`, returned when a safety classifier declines a request. *Fallback* resends that request to another model.

**1. The front door only**
*Looks like:* fallback on the user-facing handler, while queue workers and the code that retries failed calls go without.
*Problem:* those callers issue their own requests and can be refused too.
*Instead:* cover every request path. Give each background worker and each retry handler its own fallback.

**2. The assumed inheritance**
*Looks like:* an orchestrating agent has fallback, and the team believes that its subagents are protected, along with the tool that calls Claude to rank search results.
*Problem:* subagents and model calls inside tools count as distinct paths.
*Instead:* configure fallback for each of them individually.

**3. The global switch**
*Looks like:* one shared flag or cached setting decides whether fallback applies everywhere.
*Problem:* the value can drift. A request then goes out uncovered, and no error reports it.
*Instead:* set fallback on the request itself.

**4. The free refusal**
*Looks like:* cost tracking skips any response marked `refusal`, on the theory that no answer means no charge.
*Problem:* billing turns on timing and category. A refusal that cuts in after output has begun is billed. For some categories, a refusal before any output is billed as well.
*Instead:* record the `category` from `stop_details`, which can be `null`, together with `usage`, and keep refused requests in the cost report.